July 30, 2028 is the date through which qualifying U.S. K-12 schools and districts pay nothing for Anthropic's Enterprise offering for educators. The free period applies to organizations that qualify, and school and district leaders get started by verifying their district. Anthropic opened this offering to schools and districts on August 28, 2026, under the name Claude for Teachers.